**Q: Why won't Claude Code take my agent named `team:reviewer`?**

The colon is the problem. Claude Code 2.1.218 (July 22, 2026) changed agent markdown files, the files in which agents are defined, to reject agent names that contain `:`. That character is reserved for plugin namespacing, so a name you choose in an agent markdown file can't include it. Rename the agent so the name has no colon. If you have other agent files written before 2.1.218 with a `:` in the agent name, rename those as well, since the rule applies to any name containing the character.